**MCP tool annotations and host behavior**

Tool annotations, as the `build-mcp-server` skill's tool-design reference (`mcp-server-dev` plugin) describes them, are hints that the host uses for UX. All default to unset, and the host then assumes the worst case.

| Annotation | Meaning | Host behavior |
|---|---|---|
| `readOnlyHint: true` | No side effects | May auto-approve |
| `destructiveHint: true` | Deletes or overwrites | Confirmation dialog |
| `idempotentHint: true` | Safe to retry | May retry on transient error |
| `openWorldHint: true` | Talks to the external world (web, APIs) | May show a network indicator |